The decision-recording convention is an active work item of the Governance Working Group, the Model Context Protocol (MCP) group that stewards the project's governance processes and community values. Its full title in the group's charter is "Decision-recording convention: what is decided, who ratifies, where". The charter gives it the status Planning and a target date of 2027-01-31, the earliest date among the group's six listed items. Sarah Novotny, the group's interim Lead, is its champion.